**I'm writing a parser for the RBAC group members response. Is it a plain JSON array of users?**

It is an object that wraps the array. List RBAC Group Members on the Claude API (`GET /v1/organizations/rbac_groups/{rbac_group_id}/members`) returns three top-level fields:

- `data`: an array of `RBACGroupMember` objects, which are the members on this page.
- `has_more`: a boolean that tells you whether further results exist in the requested page direction.
- `next_page`: a string or `null`; a string value is the token you send as `page` to fetch the following page.

Read the members from `data`, and make sure your type for `next_page` allows `null`. Only Claude Enterprise organizations have access to this endpoint.